**Q: Am I right that Common Room's manager-report skill won't produce a leaderboard of my best and worst reps?**

Yes, that's right. The manager-report skill in the partner-built Common Room plugin (in Anthropic's knowledge-work-plugins repository) tells Claude: "Don't score, rank or compare named reps." Two kinds of output remain allowed. Team totals are fine. Per-rep raw counts are fine too, provided the reps are listed in alphabetical order and not sorted by a metric. A manager can therefore see how many tasks each rep marked done in a week, with the names running from A to Z, but the skill directs Claude not to reorder that list from highest to lowest or to attach scores to individuals.